A plastics engineer sweeping a clip from very thin to very thick worries that one broken version at the thin end will kill the whole run, and that she will be left watching a silent screen. The design-space-explore skill in Anthropic's Claude for Manufacturing plugin addresses both worries. Geometry that fails to regenerate at a range extreme, for example by self-intersecting, is treated as expected. Claude reports the failure for that variant and does not abort the batch, so the remaining Autodesk Fusion variants still get built. And because CAD operations are slow, the skill treats generation as a long-running batch rather than a single blocking call, and calls for progress reporting instead of silence until it finishes.